**`claude-1.0`, `claude-1.1`, `claude-1.2`, `claude-1.3`**

These four strings are the model IDs of the Claude 1 family. Anthropic retired each of them on November 6, 2024, with no version given a later date than the others. A retired model is unavailable, so a Claude API request that names `claude-1.0`, `claude-1.1`, `claude-1.2` or `claude-1.3` fails. On the Claude API, the Messages API answers a request for a retired model with a 404 `not_found_error`.